**Completing Claude's request after a sign-in with Claude**

The last step when someone adds an MCP connector through **Continue with Claude** (beta) is ordinary OAuth: the developer's authorization server hands Claude an authorization code of its own. Before that can happen, the person has to grant access on the developer's permission screen, and earlier still the server must locate or create the person's account. The input for that lookup or creation is the signed ID token obtained from `auth.claude.com`.